A paralegal on a paid Claude plan wanted to move a chat to the newest Fable model on his phone, then use it in Claude Cowork on his laptop, where it didn't appear. In Claude Mobile, Claude on the web, and Claude Desktop, he chooses a Claude Fable model from the model picker, the control for selecting a model. The entries read "Fable 5.2," "Fable 5.1," and "Fable 5."

For the laptop problem, the first thing to check is the app version. Using Fable models in Claude Cowork requires the latest version of Claude Desktop, so he should update the app. On a Team or Enterprise plan, an owner must also have made the model available.